Keeping a customer served after the Claude API refuses a request billed to them is the developer's decision. The request can be resent with `bill_to` set to `self` in `billing_policy`, or without `billing_policy`, so that the developer pays. That route is closed to organizations that Anthropic has limited to billing customers. Without the resend, no charge reaches the developer, whether the cause was an ended connection, a lack of credit able to pay, or a spend cap or spend limit being reached. This refusal rule belongs to Linked billing, a beta feature.